**Total beginner here. What do I need installed or set up before starting a Zoom Meeting SDK project on Windows?**

The `zoom-meeting-sdk-windows` skill in the partner-built Zoom plugin (Anthropic's knowledge-work-plugins repository) lists five prerequisites. You need a Zoom app with Meeting SDK credentials, meaning a Client ID and Secret. You also need Visual Studio 2019/2022 or later, Windows 10 or later, a C++ development environment, and vcpkg for dependency management.

Authentication uses a JWT token, and for generating that token the skill points you to a separate skill, `zoom-oauth`.